Two engineers on a small product team disagree about how wide a pop-up window should be and how fast a side drawer should open. One of them looks for a written spec to compare against and opens the Canopy build plan, which describes a JIRA-like app in Anthropic's archived riv2025-long-horizon-coding-agent-demo repository. For modals, the windows that appear over a dimmed page, the plan sets an rgba(0, 0, 0, 0.5) backdrop, a 12px border radius and 24px padding. Three maximum widths apply: 500px (small), 680px (medium) and 900px (large). A modal fades in while scaling from 0.95 over 200ms. Slide panels, the drawers that enter from the screen's edge, are 680px wide. They slide in from the right over 250ms ease-out and slide out over 200ms ease-in, so closing runs faster than opening.